At the end of a nightly run, a logistics team's Node.js script needs a text file held on Claude Platform to land in a local folder, where another tool picks it up. The developer has the file's ID and wants the shortest correct path to disk.

The Claude Files API offers this through `client.files.download` in the Anthropic TypeScript SDK, version 0.119.0 or later, with no beta header. There are three steps: download to get a response, read it as an array buffer wrapped in a `Buffer`, and write that buffer out.

```typescript
import Anthropic from "@anthropic-ai/sdk";
import fs from "fs";

const client = new Anthropic();

const response = await client.files.download("file_011CNha8iCJcU1wXNR6q4V8w");
const content = Buffer.from(await response.arrayBuffer());
await fs.promises.writeFile("output.txt", content);
```

Once the last await finishes, `output.txt` holds the file's content.